A department with several sub-agencies can split its prepaid usage among them through department-level administrators and still leave user management to each sub-agency. Defaults for those sub-agencies, such as which features are available and what Claude can connect to, come from layered configuration. Anthropic describes this as administration matching how departments are organized, and it is part of Claude for Government.